Priya builds a help widget for a furniture retailer on top of the Claude Agent SDK. Testers complain that the panel sits blank for a while and then a whole paragraph drops in at once. She checked her network code and found nothing wrong.

Nothing is broken. The Claude Agent SDK's default is to hand over finished pieces: it yields one complete `AssistantMessage` per non-empty content block, and only once Claude has finished generating that block. A content block is a unit of the reply, for example a run of text or a tool call. Until the block is done, her code sees nothing of it.

To get updates while text and tool calls are still being generated, Priya has to enable partial message streaming. She does that by setting `includePartialMessages` to `true` in the TypeScript options, or `include_partial_messages` to `True` in Python.